**Q: I sent a message while the agent's scripts were running and got nothing back for ages. Is something broken, or is that just how it goes?**

A delay like that can be normal. In a Claude Managed Agents session with async tools (a beta feature, header `managed-agents-2026-04-01`), the timing of the agent's attention to a `user.message` varies when scripts are open. The agent can read the message and respond before its scripts end, or it can read the message later. Its reply might not come until one of the scripts gives output.

Design your client so that it doesn't depend on an immediate answer. A chat interface, for example, can show the message as sent and keep listening for the reply while the scripts continue.